**The Decide step**

Decide is the step that closes each round of `/claude-api hillclimb`, the loop that improves a Claude-powered app against an eval. It checks the stopping condition set in the plan. If the user asked for check-ins and the interval has arrived, the loop reports and waits, and otherwise it goes around again. The budget works as a guide, not a wall: near the limit, a score that is still climbing or an obvious untried idea gets raised with the user, along with an offer to extend.